# Choosing a Code Review comment command

Code Review is the managed service through which Claude reviews GitHub pull requests. Each repository has a setting for when reviews run: **Manual**, **Once after PR creation** or **After every push**. Comment commands adjust this for a single pull request, partly through a subscription, which makes later pushes to that pull request start reviews.

**You want one review now.** Comment `@claude review`. It starts a single review and creates no subscription. This is the usual choice in a **Manual** repository, and in the other two modes it gets you another review right away. `@claude review once` is an identical alternative.

**You want this review and one after each later push.** Comment `@claude review always`. A review starts and the pull request is subscribed from then on. A high-priority pull request in a **Manual** repository is a typical case. On a pull request from a fork, each review still needs its own `@claude review`, even after this command.

**You remember the plain command subscribing.** Before a July 2026 update, `@claude review` did subscribe the pull request to push-triggered reviews. Anyone who depended on that should switch to `@claude review always`.

**You subscribed and want to undo it.** In a **Manual** or **Once after PR creation** repository, comment `@claude review stop`, `@claude review off` or `@claude review pause`; all three do the same thing. The subscription ends, no review starts, and a review already running is not canceled. Claude answers with a comment, and no check run appears.

**Your repository is set to After every push and you want quiet.** `@claude review stop` will not help, because pushes keep starting reviews in that mode. Convert the pull request to a draft. A review starts when you mark it ready for review again.